**Three possible values of an evaluated permission in Managed Agents**

Code that handles an evaluated permission in the beta Claude Managed Agents session Events API has three strings to branch on. The value may be `"allow"`, it may be `"ask"`, or it may be `"deny"`. The type that lists these three strings is named `BetaManagedAgentsAgentEvaluatedPermission`.

```
"allow"
"ask"
"deny"
```